An acceptance ticket at a moving company says "confirm Claude can actually reach our truck-availability tool," and the developer is unsure what evidence counts. So far she has only started the containers on the VM.

The end-to-end check for an MCP tunnel (research preview on Claude Platform) deployed with Docker Compose is a call made from Anthropic's side to an upstream MCP server, meaning one of the servers listed under `routes` in the proxy config. An upstream server can be attached to a Managed Agent or to the Messages API.

If she is testing with the sample MCP server, the proxy config maps the `echo` subdomain to it:

```yaml
routes:
  echo: http://hello-mcp:9000
```

Its routed URL is `https://echo.<your-tunnel-domain>/mcp`, where the tunnel domain has the form `abcd1234.tunnel.anthropic.com`. Should the call fail, the MCP tunnels troubleshooting guide covers connectivity, TLS and routing issues.